**Q: My cleanup script deletes beta sessions and environments with the Anthropic TypeScript SDK. I figured `client.beta.agents.delete(agentID)` would finish the job. Is that the right call?**

No. The SDK's API reference lists no `delete` method for `client.beta.agents`; the methods it lists there are `create`, `retrieve`, `update`, `list` and `archive`. What you can do with an agent is archive it:

```ts
client.beta.agents.archive(agentID, { ...params })
```

This beta method takes the agent's ID first, sends POST /v1/agents/{agent_id}/archive and returns the `BetaManagedAgentsAgent`. Your expectation comes from the neighboring namespaces: `client.beta.environments` and `client.beta.sessions` each have both `delete` and `archive`. Keep the delete calls for those two resources, and use `archive` for the agent step of the script.